**`Tunnel management API is not enabled`. Sounds like a toggle. Is it a Helm value or an `.env` variable?**

The fix isn't in your deployment files. When setup for a Claude Enterprise MCP tunnel logs `init failed` and a 403 with `Tunnel management API is not enabled`, contact your Anthropic account team. A 400 for your organization's configuration has the same fix.

Confirm the exact message before you escalate, since both statuses have other forms with other fixes. A 403 with `Permission denied` calls for running setup with a new token. A 400 with `maximum of 2 non-archived certificates` means making room for the new certificate authority (CA), and a 400 for an archived tunnel means setting up a new tunnel.